Two quick checks resolve a bare 404 `Not found` that Anthropic's Compliance API returns because of a missing or wrong key. First, make sure that the key travels in the `x-api-key` header. Second, read the first characters of the key, since key-based calls accept only two prefixes. `sk-ant-api01-` identifies a Compliance Access Key, and `sk-ant-admin01-` identifies a Console Admin API key.